Requests to Claude in Microsoft Foundry address a deployment by name. That name defaults to the model ID, so a default Claude Opus 5.6 deployment is reached like this with the Python SDK's `AnthropicFoundry` client:

```python
message = client.messages.create(
    model="claude-opus-5-6",
    max_tokens=1024,
    messages=[{"role": "user", "content": "Hello!"}],
)
```

C# and Go spell the field `Model`. A value that differs from the deployment name, a model that was never deployed, and unavailability in your Azure region are the things to rule out on seeing `Deployment not found` or `Model not found`.